Print jobs that Claude used to submit for a sign shop began bouncing the day someone approved the print queue's host company-wide so that Claude could read job status.

The approval was a Claude Tag allow entry, and an allow entry defaults to `GET`, `HEAD` and `OPTIONS`. In an Anthropic-hosted environment, once an allow entry at any precedence level limits a host to some methods or paths, unmatched requests to that host are refused. The `POST` had relied on the environment alone. Entries for `*` and entries limited only by port don't cause this.

The `POST` needs another allow entry or a credential that matches it, or a longer method list. With the beta Claude Tag API (Claude Enterprise only), send this to `POST /domains/{domain_id}`; the list replaces the stored one:

```json
{"match": {"methods": ["GET", "HEAD", "OPTIONS", "POST"]}}
```